`response.ReadAsStream()` is awaited on a binary `HttpResponse` in the Anthropic C# SDK and yields the response content as a stream. From there, `CopyToAsync` moves the content into whichever .NET `Stream` you choose. To target a file on disk, open it with `File.Open` from `System.IO`, using `FileMode.Create`:

```csharp
using System.IO;

var path = "/home/user/documents/report.pdf";

using var response = await client.Files.Download(parameters);
using var contentStream = await response.ReadAsStream();
using var fileStream = File.Open(path, FileMode.Create);
await contentStream.CopyToAsync(fileStream);
```

Here `client` is an `AnthropicClient` and `parameters` is a `FileDownloadParams`.